**What can the thinking `display` field do?**

*Short version please: what are my choices for `display` on the Claude API thinking configuration?*

The field controls what streams while the model is thinking, and it offers three kinds of behavior:

1. **Nothing readable.** The thinking still runs in full, but the final text can start sooner.
2. **A readable summary of the thinking.** This fits a chat UI, although on some models it arrives only once thinking ends.
3. **Short progress notes.** Some models write these between tool calls, and they fit an agent UI.

The exact values, the models that support each one and the defaults are in the Thinking documentation. Confirm them there for your model before picking one.